**Q: My manager wants API spend down this quarter, and context editing is on my shortlist. Good candidate?**

A: Take it off the savings list. On the Claude API, context editing clears old tool uses or thinking from a conversation, and its job is to make room in the context window. It works against prompt caching, because every clearing pass rewrites the cached conversation. In the run measured for Anthropic's platform docs, it cost more than it saved. Turn it on when a long agent loop needs window space, and in that case set the trigger high and clear in a few large batches so the rewrites stay rare.